**The investment memo Claude made looks plainer in the chat than I expected. Is that the final formatting?**

It may not be. Claude's in-chat preview of a generated document, such as an investment memo in Word format, may not show the final typography, the spacing hierarchy or the formatted tables that the document has. What appears in the conversation can therefore differ from what your investment committee will see.

Download the actual memo and open the file before you judge the layout. The file holds the complete output, and it is also where you can continue editing the memo.